**Q: My Zoom SDK auth callback on Windows is handing me a result code. Which ones should I expect, and what do they mean?**

The Windows example in the Zoom plugin for Claude (Anthropic's knowledge-work-plugins repository) switches on the `AuthResult` value passed to `onAuthenticationReturn` and handles five codes by name:

- `AUTHRET_SUCCESS`: authentication succeeded, and the example sets its `g_authenticated` flag to true.
- `AUTHRET_KEYORSECRETEMPTY`: the SDK key or secret is empty.
- `AUTHRET_JWTTOKENWRONG`: the JWT (JSON Web Token) is invalid.
- `AUTHRET_OVERTIME`: authentication timed out.
- `AUTHRET_NETWORKISSUE`: there is a network connection issue.

Any other value falls to a `default` branch that prints "Unknown error" along with the code. Only the success case changes the flag; the failure cases write a message to `std::cerr`.